**Request, organization and list limits for project tags**

Three limits on Claude project tags (in beta in the Admin API) apply at different levels. The request limit allows 64 tag keys in one request to set tags, and keys whose values are being removed are part of that number. The organization limit is also 64, but it counts active tag keys. The list limit allows 250,000 active values on the list of one tag key.